Would a longer-lived prompt cache entry pay off for a particular Claude API application? Its request timestamps can bound the answer. Some gaps between consecutive requests exceed a shorter time to live (TTL) yet fit inside a longer one, and those requests turn from misses into hits. Simulating hits over the sorted timestamps for every TTL the platform offers, then taking the difference between durations, captures them. The simulation is the TTL walk, and the difference is the ceiling of the longer-TTL lever.